At most one tool call per turn is something a Claude Messages API request can ask for. It suits code that extracts just one `tool_use` block, as a simple `get_weather` exchange does, and such an exchange repeats the request on both its initial call and the call that returns the result. The field that expresses it is `disable_parallel_tool_use`, nested in `tool_choice`. The follow-up call in the Anthropic Python SDK:

```python
followup = client.messages.create(
    model="claude-opus-5-6",
    max_tokens=1024,
    tools=tools,
    tool_choice={"type": "auto", "disable_parallel_tool_use": True},
    messages=messages,
)
```